Each outside AI service in the RTMS AI integration guide of the Zoom plugin for Claude has its key in an environment variable. Live transcription through Deepgram reads `DEEPGRAM_API_KEY`, transcription through AssemblyAI reads `ASSEMBLYAI_API_KEY`, and the sentiment analysis call to OpenAI reads `OPENAI_API_KEY`. The code picks these up from `process.env`:

```javascript
const deepgram = createClient(process.env.DEEPGRAM_API_KEY);
const aai = new AssemblyAI({ apiKey: process.env.ASSEMBLYAI_API_KEY });
```

For OpenRouter's free models, the guide lists a fourth variable, `OPENROUTER_API_KEY`, shown with the placeholder `sk-or-...`.